**If I delete a line from a resource file, does the setting go away?**

*And the reverse worry: will `ant apply` wipe fields I never mentioned?*

Removal works when the API permits it, and unmentioned fields are safe. `ant apply` is the `ant` CLI command that updates Claude API resources to match your files. There are three cases:

- You delete a field from the file and the API allows clearing it: the field is cleared on the resource.
- You delete a field the API can't clear: its current value stays.
- You never set the field: its current value stays too.

To check before committing to a change, run with `--dry-run`, which prints a field-by-field diff of each update and changes nothing.